Claude Code drafted a project proposal for Marek, a freelance consultant, and handed him a link. He spots a clumsy sentence he'd rather fix by hand, and he also wants the timeline section reworked to match what they discussed.

The proposal is a template-based artifact: Claude filled one of the artifact templates on his claude.ai account, here Claude Docs. Marek has two ways to change it. Opening the link takes him to that template's editor on claude.ai, where he can edit the artifact himself. He can also keep asking Claude for changes from his Claude Code session.

He fixes the sentence in the editor and asks Claude in the terminal to revise the timeline. Because this is the Docs template, the Claude Docs connector has to be on, since Claude uses it to write the content.